**How the Anthropic SDK for Rust documents itself**

The `anthropic` crate is Anthropic's Rust client library for the Claude API, kept in the GitHub repository anthropics/anthropic-sdk-rust. The repository's contributor file, CLAUDE.md, says that the repo has no guides. Usage instructions live on the SDK's page of the docs site, and whatever a caller must know about one item goes into that item's docs in a line or two. Every code block compiles, and the wrapper code around a snippet is written as hidden lines.

Two readers are assumed for docs, comments and messages. One is an SDK engineer who knows little Rust, and the other is a Rust engineer who is new to this API. Writers address both in full sentences with standard technical terms such as returns, deserialize, symlink, localhost and cancel safe, in the manner of the tokio or reqwest docs.

An editor's hover shows nothing but the docs of one item, so each public item's docs have to stand alone. A product term is named or linked the first time it appears: "message batch", not "the batch". Where a pronoun could point at two things, the noun is repeated. Each case gets its own sentence, three or more conditions become bullets, and a rule is followed by its consequence, meaning what fails and what to do instead.

The vocabulary is fixed at one word for one thing. A *response* answers an HTTP request, and a *reply* is the model's message. A *call* covers all of its *attempts*. A field is *missing* or *has the wrong type*. The API *rejects* a request, while a *refusal* comes from the model.